The related-skills-surfacer skill belongs to Legal Builder Hub, the Claude marketplace plugin for finding, evaluating and installing community legal skills. It suggests community skills based on the user's recent activity in other plugins. The skill checks whether the community has built something relevant to a task, and its description says that it "mentions it once, non-intrusively."